**`task`, `type`, `level` and `cluster` in the Claude Cookbooks latency files**

`task`, `type`, `level` and `cluster` are four fields on each line of `sweep.jsonl` and `baseline.jsonl`, the latency optimization result files in the anthropics/claude-cookbooks repository. `task` holds a task's id, `type` holds its job, and `level` holds its level. `cluster` names the group of tasks that are redrawn together. When tasks are independent, `cluster` is simply the task's own id.